Comparing a sandbox container's trusted certificate authorities with the list on his own workstation, a site reliability engineer at a publishing company finds a few entries absent. He suspects that the image build went wrong.

The absence is a known gap in the Kubernetes recipe for Claude Managed Agents self-hosted sandboxes, which installs with the `cma-sandboxes` Helm chart. Both of the recipe's images leave four root certificates out of their trust store:

- emSign ECC Root CA - G3
- emSign Root CA - C1
- emSign ECC Root CA - C3
- AAA Certificate Services

A program in either image that reads the trust store cannot connect over TLS to a service whose certificate chain ends only at one of these roots. The engineer's useful next step is to check which roots the services his agents call chain to.